# Worked example: a skill update reaching one Claude for Excel pane

An organization deploys Claude for M365 through an LLM gateway. Its bootstrap endpoint returns a `skills` array of 12 admin-provisioned skills, each with a `url` and a `sha256` hash of the file.

**0 s.** The user opens the add-in's pane. It holds no copies, so it downloads all 12 files. The admin then replaces `forecast` and updates its `sha256`.

**20 s after the pane read the skills.** The user selects New chat. No call goes out, because New chat and first messages trigger at most one extra call every 30 seconds per pane, counted from that last read.

**25 s.** The user types `/` to open the skills list. This always calls unless an earlier call is pending or skills are still loading; during a reply from Claude, it would call when the reply ended. The pane keeps one such call open, ends it after 10 seconds unanswered, and has no other per-minute limit.

**26 s.** The array reloads and only `forecast` is downloaded. Entries with an unchanged `sha256` keep their copies, and inline `content` entries would be skipped as well. Scheduled bootstrap calls follow the same rule, for skills within the limit of 200.

**27 s.** The user sends a message while the download runs. The load happens in the background, so the chat proceeds without the new version.

**29 s.** The last download ends and the load's skills become available together. Later messages have the update, and a list open at that moment shows it. Had the call failed or passed 10 seconds, the pane would have kept its existing skills.

**Variation.** Suppose the admin forgot the hash. The pane would notice nothing, keep the old `forecast` and send no warning log record until it loaded again. Removing the file has the same silent effect.